An identity administrator at a logistics firm asks Marek which address the browser should return to after login, so she can allow it for his tests. Marek also wonders whether he could point it at the team's staging hostname.

He is testing an OAuth-protected MCP server with the MCP Inspector. The return address is the redirect URI, and the Inspector's default is:

```
http://127.0.0.1:6276/oauth/callback
```

The `--callback-url` flag changes it, but the new value must be a loopback address, meaning one that points back to the same machine. The staging hostname is therefore ruled out. Whichever URI Marek uses has to be known to the authorization server: listed in `redirect_uris` of the client metadata document he hosts, or registered for his pre-registered client.